# Decision guide: settling which TRES Finance report to generate

The tres-report-create skill belongs to the TRES Finance plugin for Claude Code and responds to every report creation request, whether the user says "export", "run a report", "create a report", "generate a report" or "give me a CSV/XLSX of". Before an export is triggered, clarifying scope is mandatory, and the questions below follow it.

**Is it clear which report is wanted?** The report type is required. When the need is unclear, the skill directs Claude to the tres-report-advisor skill first, then back to tres-report-create for generation.

**Is the named report in the skill's catalog?** If so, its `exportFormat` (the report's code) comes from the table. A request about wallets or counterparties, for example, may match an ACCOUNTS report: Organization Wallets is INTERNAL_ACCOUNTS, Contacts is CONTACTS and Third Party Addresses is THIRD_PARTY_ADDRESSES. The GENERAL group holds Chart of Account (CHART_OF_ACCOUNT), ERP Rules (ERP_RULES) and Connected Custodians (CONNECTED_CUSTODIANS).

**Is it missing from the catalog?** The skill tells Claude to derive the report from the schema and not to guess. The org catalog evolves, so the skill regards `availableReportTypes` as authoritative:

```graphql
query { availableReportTypes { name exportType entitiesType llmDescription } }
```

**Does the report require a date range?** If it does and the user gave none, Claude must ask.

**Was a currency named?** Without one, the value is `"usd"`.

**Does the user want analysis or only the file?** An analysis goal is needed just in the first case, and the fallback is a general summary covering totals, top items and trends.